**Querying the same PDF repeatedly**

Repeated questions about one PDF perform better in the Claude Messages API when the document is cached. Prompt caching does this, and you enable it by giving the `document` block a `cache_control` key, outside `source`, set to `{"type": "ephemeral"}`. Keep the question in a later `text` block. The Anthropic Python SDK call below assumes `pdf_data` is the PDF encoded as base64.

```python
client = anthropic.Anthropic()
message = client.messages.create(
    model="claude-opus-5-6",
    max_tokens=1024,
    messages=[{
        "role": "user",
        "content": [
            {
                "type": "document",
                "source": {
                    "type": "base64",
                    "media_type": "application/pdf",
                    "data": pdf_data,
                },
                "cache_control": {"type": "ephemeral"},
            },
            {"type": "text", "text": "What are the key findings in this document?"},
        ],
    }],
)
```